A research agent mixes slow web crawl jobs with many quick database lookups. Since the developer turned on automatic clearing of old tool output, nearly every lookup seems to break the prompt cache.

The cause lies in how context editing treats async tools on the Claude Messages API. An async call is one first answered with `status: "running"` and completed by a later result. The `clear_tool_uses_20250919` edit never removes such a call or any of its results, even once the call has ended. Those retained crawl results can hold the prompt above an `input_tokens` trigger, which is the default kind. While the prompt stays above it, each new ordinary result can make the edit clear an older one, and every clearing invalidates the cache.

Set `clear_at_least` on the edit so that clearing happens in larger batches.